A freelance marketplace uses Claude Sonnet 5.6 to help clients scope jobs before posting them. A client pastes in a task, translating a product catalog, and the duration in the reply looks unrealistic for a human translator.

This follows from how Claude Sonnet 5.6 estimates time. When you give it a task, its time estimates usually assume that it does the work itself. The marketplace needs a schedule for a person, so the prompt has to say so. Ask for a timeline explicitly, and state who will carry out the work:

```text
Give a timeline for this job. One freelance translator will do the work, not you.
```

Check this when migrating prompts to Claude Sonnet 5.6, since instructions written for another model can work differently on it.